Anyone who wants to learn about Claude in Chrome or Claude for Microsoft 365 can find a lesson on each inside Claude Academy's "Introduction to Claude Cowork" course. The Chrome lesson is listed first and the Microsoft 365 lesson second, right after the course's material on skills and plugins. The heading that holds this pair of lessons is "Use Claude wherever you work".